Pricing a job raises two questions first: which position is it, and which place is it being compared in? A market analyst at a consultancy runs into both while working out pay for a new hire in another region, and she looks for the lookup tools that Claude has through Ravio.

The Ravio MCP, listed in the Claude marketplace, includes two tools whose names begin with `find_`:

```
find_benchmarking_locations
find_job_positions
```

The first names benchmarking locations and the second names job positions. Both sit in the tool list of an MCP that, by Ravio's description, connects Claude to compensation benchmarks built from live employee records and lets a user price a role in conversation. Market Analyst is one of the qualifying roles, together with Admin, HR and Recruiter, provided it is held on a paid Ravio plan.